# Design note: isolating Claude Tag sessions on a self-hosted environment

**Context.** Claude Tag is Claude in Slack, and its channel sessions run on an environment that an Owner chooses for a channel, a workspace or the whole organization. When the chosen environment is self-hosted, the organization operates the runner processes and decides what containers or VMs they run in.

**Risk.** A container shared between sessions retains data. Session transcripts and Claude Tag memory are left behind, and that includes memory from private channels and group DMs. A later session that lands on the same container or disk can read this material and can also modify it.

**Design.** Anthropic strongly recommends one fresh container or VM per session. In practice:

- Launch every runner process in a new container or VM, and destroy it when the process exits.
- Run the process with these values, the second of which is the default:

```
--capacity 1
--drain-grace-sec 0
```

- Don't carry a filesystem over from one runner restart to the next.

**Related decision: credentials.** Per-session containers don't make environment variables a safe place for secrets. Every session on the environment still reads those variables, and Claude can print their values. API keys and tokens therefore go in connectors, which hold a credential outside the sandbox and attach it to matching requests at the network layer.

**Rejected alternative.** A long-lived container or a disk reused across restarts lets one session's transcripts and memory reach the next session, which is the exposure this design prevents.